Transcription needs differ: one user uploads a single file, another holds a whole archive in S3, a third wants Zoom recordings exported and transcribed again. Other teams process audio for compliance or QA, turn customer support calls into operational insights, or show text from a browser microphone as it accumulates. These six cases are the high-level Zoom Scribe scenarios laid out by `scribe`, a skill in the partner-built Zoom plugin for Claude found in the anthropics/knowledge-work-plugins repository on GitHub.